With Argo CD or `helm template`, no safeguard prevents chart 3 of the MCP tunnel from overwriting a research preview install, so the chart of that old install is left untouched. The migration path in Claude Enterprise is to build a separate new tunnel and keep the old one running until the switch. This replacement procedure applies to any tunnel whose page in claude.ai carries the banner "This is a beta tunnel", which can't be upgraded in place.